For a messy CSV, Excel sheet or Parquet file, one approach is to load it as text first, locate the bad values, cast and trim them, drop duplicates and save the result, all in DuckDB SQL. In the Claude marketplace, this sequence is what the Supersql plugin's supersql-cleaning-files skill is listed as doing.